Kenji, a front-end developer at an online auction house, must show a Zoom meeting inside the company's website with the house's own video layout. Bidders join an ordinary Zoom meeting, yet the screen has to follow his design. He is unsure which SDK fits.

The `zoom-general` skill in the partner-built Zoom plugin (Anthropic's knowledge-work-plugins repository) lists this as Custom Meeting UI (Web): a custom video UI for a real Zoom meeting in a web app, built with Meeting SDK Component View. It routes the work to `zoom-meeting-sdk-web-component-view` plus `zoom-oauth`.

The deciding detail is that the call is a real meeting. The skill's routing guardrails prefer `zoom-meeting-sdk-web-component-view` when a prompt says meeting plus custom UI, video, layout or embed, and they reserve `zoom-video-sdk` for a custom session product rather than a Zoom meeting. Kenji continues with `use-cases/custom-meeting-ui-web.md`.